There is no way to revise a finding after reporting it to Anthropic on a Safety Case, so a team should complete its investigation of the flagged messages first. Suppose a team answers `violation` and afterward decides that `no_violation` was right: the first answer stands. The reason is that responding through the Safety Cases API, which is in beta, closes the Safety Case.